A pipeline offering `get_order_info`, `send_email` and `create_invoice` might break if Claude answers in plain text or sends arguments that don't fit a tool's `input_schema`. On a model that permits forcing, Claude Opus 5 for example, both risks can be closed together, provided manual extended thinking is off. Claude Opus 5.6, Opus 5.5, Sonnet 5.6, Sonnet 5.5, Fable 5.2, Fable 5.1, Mythos 5.2 and Mythos 5.1 reject the approach with a 400. Mark the tool definitions `strict: true` (strict tool use) and set the `tool_choice` type to `any`.